# Self-test: match the Claude Platform date to the change

Try each question before reading its answer.

**1. A script called `claude-sonnet-4-5` on the Claude API on December 2, 2026. What came back?**
An error. Claude Sonnet 4.5 had been retired on the Claude API on November 30, 2026, and the dated ID `claude-sonnet-4-5-20250929` was retired with it. The recommended upgrade was Claude Sonnet 5.5.

**2. What is significant about January 22, 2027?**
It was the date scheduled for retiring Claude Opus 4.5 on the Claude API. Anthropic announced the deprecation on November 23, 2026, covering `claude-opus-4-5-20251101` and `claude-opus-4-5`, and pointed developers to Claude Opus 5.5.

**3. Do those two retirement dates hold wherever Claude is offered?**
They were stated for the Claude API. A team on another platform should look up its dates on the Model deprecations page.

**4. Which product reached Amazon Bedrock on December 1, 2026, and who runs it there?**
Claude Managed Agents, in beta. AWS is the operator and the party that bills for usage, and access is governed by AWS IAM.

**5. As of December 4, 2026, could a Claude Enterprise organization stop an upload on claude.ai before it was stored?**
For some files, yes. File checks for Inference hooks were in beta for Claude Enterprise organizations, and they let the organization's AI security server allow or deny some member uploads ahead of storage. An answer claiming that every file passes through the check is wrong.